**Q: My hunch is that we can reuse our input-screening techniques on the agent's output side, and that writing output patterns should be something we're well placed to do. Fair?**

Yes on both counts, with one distinction. Anthropic's "Zero Trust for AI agents" guide says the techniques from input sanitization apply to output filtering as well, but the objectives differ. Input sanitization protects agents from malicious actors, while output filtering is typically used to prevent data loss. On your second point, the guide names an advantage at the output stage: an organization knows the data it owns and processes, which puts it in the best position to develop patterns that match that data.